**Q: Search output from the Enterprise Search plugin labels sources as `~~chat:` and `~~email:`. Looks like an unfilled template. Bug?**

It isn't a bug. The Enterprise Search plugin in anthropics/knowledge-work-plugins uses `~~category` references extensively as source labels in its search output, and its CONNECTORS.md calls them intentional. Each label is a dynamic category marker that resolves to whatever tool is connected in that category. The plugin's README gives an example of results labeled this way:

```
~~chat: #engineering thread from Tuesday with the decision
~~email: Follow-up email from Sarah with the spec
~~cloud storage: Updated API design doc (modified yesterday)
```

Here `~~chat:` points to the connected chat tool and `~~email:` to the connected email tool, whichever products those are.